`ppc-audience-segmentation` is a planning skill included in PPC & Paid Media Skills, the Automations.app plugin in the Claude marketplace. According to the listing, it plans compliant prospecting, retargeting, exclusions, and audience tests. The description sets one limit on how it works: the skill does this planning without uploading lists.